`mcp_toolset` is the `tools` entry type that gives a Claude Managed Agents agent the tools of an MCP server. Its `mcp_server_name` repeats the `name` of a server declared under `mcp_servers:` in the Ruby SDK's `client.beta.agents.create`. The declaration holds `type`, `name` and `url`, and no authentication, because auth belongs in a vault.

```ruby
agent = client.beta.agents.create(
  name: "GitHub Assistant",
  model: :"claude-opus-5-6",
  mcp_servers: [
    {type: "url", name: "github", url: "https://api.githubcopilot.com/mcp/"}
  ],
  tools: [{type: "mcp_toolset", mcp_server_name: "github"}]
)
```